Every sub-feature of Claude Managed Agents (beta) shares one "Not eligible" status with the product as a whole. A workflow run, meaning one execution of an agent-written program that runs many agents, falls under it. So does dynamic workflows, the feature that lets the agent write such programs and start the runs. The status in question is the product's HIPAA status.